Say an MCP tool returns a link and you want the agent to read that page on self-hosted Claude Managed Agents. Send the link in a user message, and do the same for a URL found only in a file or a system prompt. The reason is a rule on `web_fetch`: agents fetch only URLs that came from user messages, custom tool results, search results or fetched pages.